# Decision Guide: Workflow or Agent on Claude Platform

Use this guide after a test has shown that a single Messages API request, where Claude's one answer is the result, falls short.

**Who should pick the next step?** In a workflow, your code does, sending requests in an order written in advance. In an agent, Claude does, choosing each step and which tools to use.

**Can you write the steps down before the first input arrives?**

- Yes, the task splits cleanly into fixed steps: choose a workflow.
- No, the next check depends on what Claude finds, as when it looks up a customer's order: a workflow no longer fits.

**Is the task open-ended?** An agent is only for tasks where the number of steps is hard or impossible to predict, the steps can't be listed beforehand, and Claude must pick each one with the tools you give it. A missing parcel qualifies: Claude looks up the order history, sees that the parcel went to an old address, reads the policy articles on wrong addresses, then issues a refund or updates the ticket.

**Does the task pass all three questions?**

1. Is a better result worth the higher cost and the longer wait?
2. Does Claude do this kind of task well?
3. Can a wrong step be caught and recovered from, with tests, a review, or a rollback?

A single no means staying with a workflow or a single request. For support tickets, keep the workflow for the kinds whose steps you can list and send the rest to a person. If a person approves each refund, the third answer is yes.

**If you choose an agent,** managed agents provide a managed environment that runs the agent and its tools, so you don't build that part yourself.